A Claude Code plugin sometimes ends up with the same name as the folder it lives in, even though nobody wrote that name in a file. This is the fallback for a missing manifest. When you start a session with `--plugin-dir`, which loads a plugin for that one session, and the plugin has no `.claude-plugin/plugin.json`, Claude Code takes the directory's name as the plugin's name.